**Q: I'm new to Claude Code plugins. A teammate told me to "add our marketplace" first. How do I do that, and does it have to be on GitHub?**

GitHub isn't required. A marketplace is where Claude Code installs plugins from, and you register one with this shell command:

```bash
claude plugin marketplace add <source> [options]
```

The `<source>` can be a GitHub repository, a git URL, a hosted `marketplace.json` file, or a local path. The command also declares the marketplace in a settings file. How you write `<source>` determines both the source type and how Claude Code fetches the marketplace. For instance, `owner/repo` is cloned from GitHub, while `./path` pointing at a directory is read in place.